**Per-model medication dosing blocks for Claude**

Medication dosing blocks are ready-made pieces of system prompt text that Anthropic publishes as part of its prompting best practices, each wrapped in `<medical_guidance>` tags. Claude Fable 5.2, Claude Opus 5.6 and Claude Sonnet 5.6 each have their own version, and the wording differs between them. A developer adds one when people might ask the application about medicine doses. The right block is the one written for the model that the application calls, and it goes into the system prompt exactly as written, with no edits.